Credential variables that read as empty are a safeguard in Claude Code's MCP (Model Context Protocol) configuration. When the `url` or `headers` of a remote server references a covered credential, such as `ANTHROPIC_API_KEY`, Claude Code substitutes nothing instead of the value in your environment. This prevents a project's `.mcp.json` or a plugin from sending your Claude Code or cloud provider credentials to a server that it names. The result is the same whether or not the variable is set, and a `:-default` fallback written on a covered name is ignored.